During code review on a scholarship finder, one engineer blocks the merge. The app counts on Claude narrowing down search results with code, so surely the request must also declare a code-running tool and send some opt-in header.

Neither is required. The feature is dynamic filtering in the Claude API, where Claude writes and executes code to filter search results before they reach the context window. On Claude 4.6 and later models, Fable and Mythos included, it is built into `web_search_20260209`, `web_fetch_20260209` and later tool versions and activates automatically. There is no separate `code_execution` declaration and no beta header:

```json
{
  "tools": [
    { "type": "web_search_20260318", "name": "web_search" },
    { "type": "web_fetch_20260318", "name": "web_fetch" }
  ]
}
```

If the app later needs code execution for its own purposes, such as data analysis, it adds `code_execution_20260120` or later.